A junior systems technician at an architecture firm has been told to switch off one model in Claude Code for the firm's scripting team. She understands the goal but has never seen it done, and she wants a worked example that shows which file is involved and how a model gets named in it.

Anthropic's changelog entry on blocking models includes an illustration of this. It shows a Claude Code file named `managed-settings.json`, with the `deniedModels` setting highlighted as it blocks the model `claude-opus-5-5`. From the example she learns that the file is `managed-settings.json`, that the setting is `deniedModels`, and that the blocked model is written as an identifier, here `claude-opus-5-5`. The setting is a managed one that admins use to block specific models, and it applies even when `availableModels`, the list of allowed models, permits the same model.